**Q: I'm new to running our MCP tunnel in Claude Enterprise. Can I generate a setup token myself, and what happens if the replacement doesn't help?**

Creating one takes an Owner, which means someone with the Owner or Primary Owner role. That person opens the tunnel's page from **Organization settings > Tunnels** in claude.ai and creates the token for that tunnel under **Setup tokens**. Unless you hold one of those roles, ask someone who does.

Run setup again once you have it. Should setup fail in the same way with the new token, the next step is to contact your Anthropic account team. For a research preview tunnel in claude.ai, this procedure applies only from release 3.0.0 onward.